During a Model Context Protocol (MCP) community meeting, a student named Ravi watched one participant repeatedly insult another. He considered posting about it in a busy Discord channel, but he was unsure whether meetings were covered by any rules or who could act on a complaint.

The MCP Code of Conduct covers his case, because it governs every channel, repository and meeting of the project. Ravi should email his report to mcp-coc@anthropic.com. The project's Community Moderators handle reports sent there, working under the MCP Contributor Ladder, and they escalate to Core Maintainers when needed. The same address is the right one if the behavior he saw had happened in a pull request thread or on Discord instead of in a call.